**Q: Checklist, please: 403 when reading a flagged message, Safety Cases API, Claude Platform.**

Four items apply to a message read, meaning a request to read a flagged message, on Claude Platform:

1. The request sends an access token for flagged messages, and that token has the `flagged_messages:read` scope.
2. The user or service account behind the token has the admin role. The scope alone isn't sufficient.
3. Neither `ANTHROPIC_API_KEY` nor `ANTHROPIC_AUTH_TOKEN` holds a different credential. Unset whichever does.
4. If your organization has an IP allowlist, the request comes from an address on that list.

This list is specific to Claude Platform. On Claude Platform on AWS or Claude Models on Google Cloud (Anthropic managed), a 403 on a message read calls for rechecking each "Get access" step.